An application may want to add some text to the same user message that returns tool outputs to Claude. In the Claude API, that text goes after all of the `tool_result` blocks, never ahead of or between them. This ordering is one of two formatting rules, the other being that all results travel together in one user message. Following both keeps parallel tool use, Claude's calling of multiple tools per response, working.